Copying the full discovery link from her identity provider's console, a school district technician pauses before pasting. Does Claude Desktop want the whole address, and does a trailing slash matter?

She is filling in `issuer` in the `bootstrapOidc` object, which tells Claude Desktop which OpenID Connect provider signs users in to the district's bootstrap server, an HTTPS endpoint that returns per-user configuration. The value is the provider's discovery URL without `/.well-known/openid-configuration`. A link such as `https://idp.example.com/district/.well-known/openid-configuration` therefore becomes `https://idp.example.com/district`.

For the slash, she opens the discovery document and reads its `issuer` value. If that value ends with a slash, her entry should end with one too:

```json
{"clientId":"YOUR_CLIENT_ID","issuer":"https://idp.example.com/district/","scopes":"YOUR_SCOPES"}
```

In an MDM profile, she writes the whole object as one JSON string.